Twelve hours is the longest that a minted `api_key` value can last on Claude Platform on AWS, so asking for 24 hours yields 12 at most. The key ends sooner if a shorter duration was requested or if the credential behind it expires first. Whichever of the three limits arrives earliest sets the lifetime of this credential, the short-term API key, which serves where SigV4 signing isn't practical.